**Aren't `overloaded` and `too_many_requests` synonyms?**

*Seeing both from the advisor tool, plus the odd `execution_time_exceeded`.*

They have different meanings. All three concern the advisor sub-inference, the server-side run of the advisor model that happens when the executor model asks for guidance through Claude's advisor tool (beta, Messages API):

| `error_code` | What happened to the sub-inference |
| --- | --- |
| `too_many_requests` | It was rate-limited. |
| `overloaded` | It ran into capacity limits. |
| `execution_time_exceeded` | It timed out. |

Each arrives in an `advisor_tool_result` block with content type `advisor_tool_result_error`. None of them fails the request, and the executor continues without further advice.